**Q: Does Claude Code use any of these context tricks itself, or is it all theory for API developers?**

Claude Code runs several context management strategies in production. For long conversations it uses compaction, which distills the contents of the context window into a high-fidelity summary so work can continue with minimal performance degradation. For persistence across sessions it uses two complementary memory systems. Memory in this sense is structured note-taking to persistent external storage, which avoids keeping everything in active context.

Developers building their own agents can get these kinds of strategies from Anthropic's API, which offers server-side compaction and the memory tool first-party, along with context editing, the feature that includes tool-result clearing.